**The structure of a session with workflow runs**

A Claude Managed Agents session that uses dynamic workflows, a beta feature on every model, has a shallow structure. At the top is the primary thread, where the session's agent works. That agent can write a workflow, a program that runs many agents and combines their results. Each execution of a workflow is a run, and the run's agents work in threads that the server creates.

The hierarchy stops there. Only the agent on the primary thread starts runs. An agent inside a run's thread can't start one, so runs never nest.

Each level has its own bounds. A session can have 10 runs open at once by default, and idle runs count. An attempt to start another is refused: the agent's tool call gets an error, and the client gets a `workflow_run.error` whose `error.type` is `max_workflow_runs_error`. The number of runs a session starts over its life is unlimited.

Inside one run, 64 threads can work at once, a number the API doesn't guarantee. At that ceiling the run creates no more threads until one finishes. Over the run's whole life the workflow can start 1,000 agents. If it asks for more, the server starts no further agent and the run ends with `thread_limit_error`.

A run's threads also follow different rules from the session's other threads. The session's child-thread limit doesn't apply to them. A client can't stop one by its ID, and it can't archive one while the run is open.